**Q: A colleague left and I want to retire the MCP tunnel he set up. I have the developer role in our Anthropic org. Can I archive it myself?**

No. Archiving an MCP tunnel in the Claude Console takes the admin role in your organization. The same holds for the other changes: creating a tunnel, rotating its token, and managing its certificates are all admin actions. The developer role is read-only here. It lets you view the **MCP tunnels** page and open any tunnel's details, so you can identify the right tunnel and pass its ID to an admin, who then archives it. MCP tunnels, which route traffic to MCP servers in your private network, are in research preview on Claude Platform.